**Decision Guide: Which Bucket Does a Flaw Belong To?**

The evaluation rubrics in Anthropic's k12-teacher-skills repository serve two paired goals. One is quality, meaning strong pedagogy and appropriate rigor. The other is usability, meaning formatting and scaffolding that let a real teacher put the output to work. When AI-generated classroom material disappoints, these questions help locate three kinds of flaw among the buckets.

**Does the plan treat student difficulty vaguely?** This is a Pedagogy (P) matter. A plan that says only "some students may struggle" fails. The P criteria want attention to *points of difficulty*, covering the patterns, why they arise and the teacher moves for each. The term is broader than "misconceptions", which implies that students hold incorrect beliefs.

**Was the task made easier for some students?** Turn to Rigor (R) and its check on grade-level access for all students. The deciding question is whether a scaffold preserves the core challenge.

- Supports were added and the full standard remains, including its hardest cases: this matches the check, which wants access supports to be additive.
- The work was simplified below the standard's cognitive demand with no such scaffold: this is reductive and misses the check.

Differentiated materials get no exception, since below-level tiers are expected to carry the full standard with scaffolding and not a simplified version of the task.

**Is the problem in the conversation instead of the documents?** Then it belongs to Model Scaffolding (M). Examples include a model that generated without asking for missing information, waited for another prompt before producing student-facing materials, or ended Turn 1 without meaningful follow-up options.

Flaws in the artifact's structure, length or layout go to the remaining bucket, Output/Formatting (O).